**Planning in Claude Code now that the cloud planning command is gone**

To get planning done in Claude Code, use plan mode; the `/plan` command asks Claude to write a plan ahead of a large change. Claude Code once had a separate command that handed a planning task to a cloud session for review in the browser. That command was `/ultraplan <prompt>`, and it is no longer available, with plan mode taking its place.